A 400 error from the Claude API can come from asking a model released before Claude 4.6 to run inference in a particular geography. Those older models have no support for that option, and they are billed at standard pricing. The parameter that triggers the error on them is `inference_geo`, which needs Claude 4.6 or a later model and has to be left out of requests to earlier ones.